Whether a cached prompt is actually being hit is a question answered by the Claude API response rather than by the request code. A Ruby application can log two token counts after each call and inspect them. With the Anthropic Ruby SDK, given a `message` returned from `client.messages.create`, those counts are `message.usage.cache_read_input_tokens` and `message.usage.cache_creation_input_tokens`.

```ruby
puts "Cache read: #{message.usage.cache_read_input_tokens}"
puts "Cache creation: #{message.usage.cache_creation_input_tokens}"
```